**A note to a new teammate about watching our agents**

Hana,

You asked how I keep an eye on our Claude Managed Agents sessions. I use the `ant` CLI, version 1.32.0 or later, and one command:

```bash
ant beta:sessions connect sesn_011CZkZAtmR3yMPDzynEDxu7
```

It pulls up the session's transcript and keeps it moving live as the agent works. Mostly I only read, but the same screen lets me send the agent a message, interrupt it, or allow or deny a tool call that is waiting for approval.

Three things confused me in my first week.

The first was a screen that seemed frozen. I had used Page Up to reread something, and scrolling up pauses following. Page Down moves forward through the transcript, and End makes the view follow new activity again.

The second was how to leave. Ctrl+C detaches your terminal, as does Ctrl+D when the input line is empty, and the session carries on without you. Connect again later and the full history loads. When you want the agent itself to stop what it is doing, press Esc while it is running, which sends a `user.interrupt` event.

The third was scripting. I put the command in a nightly script, which is the wrong place for it: unless you pass `--web`, it needs an interactive terminal. Scripts have their own pair of commands, `ant beta:sessions:events stream` and `ant beta:sessions:events send`.

Try it on tomorrow's session and detach a few times to see the history reload.